**Doesn't the built-in toolset include web access anyway? My Claude Managed Agents agent has `agent_toolset_20260401`, and I need today's competitor prices from it.**

Check the toolset's `configs` list. If it looks like this Python snippet, both web tools are switched off:

```python
"configs": [
    {"name": "web_fetch", "enabled": False},
    {"name": "web_search", "enabled": False},
],
```

An agent configured that way doesn't suit a job that reads live prices, such as a competitor-pricing report. That job's agent needs `web_search` and `web_fetch` both enabled, so change each value to `True`.

The environment matters too. Under `limited` networking the tools reach only the hosts in `allowed_hosts` and return nothing when the list is empty, so list the pricing sites there. A listed host is also open to the sandbox.